Pull request metadata shows whether planning first is paying off. It reveals what share of changes merge from the first implementation pass and how long it takes from plan approval to a merged PR, which serve as leading indicators. It also yields rework cycles per change, a lagging indicator, along with which a team tracks how often the merged diff still matches `plan.md`, the committed plan. Claude Academy's AI-native SDLC playbook uses these figures to measure its Claude Code plan mode play.